A platform engineer sets an alarm for the middle of the night so he can look in on a job that spans several days and correct it if it has drifted. He asks whether anyone has reported a model that catches such errors itself.

Yusuke Kaji, General Manager of AI for Business at Rakuten, reported that about Claude Fable 5 in Anthropic's July 2026 article. According to Kaji, the model changed the calculus for days-long agentic runs because it checked its own work as it went, far more often than any prior model.

"We tested Fable, and we love its capability for self-reflection and self-verification," Kaji said. "Compared with previous models, it understands its mistake before I point it out at 2 a.m. or 3 a.m.—so that I can sleep." The comparison with earlier models is Kaji's, drawn from Rakuten's testing.